A UX designer has mocked up a screen of charts fed by AI-generated text. Her worry is that the layout only works if the model returns results in a dependable shape every time, and she wonders whether another product team has managed this.

The meeting intelligence company tl;dv did, according to the Claude case study about it. The improved quality and consistency of Claude's output allowed tl;dv to put AI-generated insights into more sophisticated user interfaces, including graphs and dashboards. Aranzazu del Castillo Figueruelo, Designer and Researcher at tl;dv, explained why: "Embedding AI into more sophisticated User Interfaces requires the AI to deliver consistent, well-formatted results." She said reliability and consistency really matter for the Product Team, and gave her verdict: "Anthropic is the only AI that satisfies our requirements."